**Q: Our network team wants to know what to lock down around the MCP tunnel components for Claude Platform. What do I hand them?**

Give them two restrictions for the tunnel stack (MCP tunnels on Claude Platform are in research preview).

The first is a proxy setting, `upstream.allowed_ips`. Fill it with the smallest CIDR ranges that still cover your MCP servers. It is the proxy's primary defense against SSRF (server-side request forgery).

The second is enforced in your infrastructure. The proxy and cloudflared should be able to reach only the destinations listed in the tunnel's network requirements, and nothing beyond them. On Kubernetes, enforce that with NetworkPolicy. On Docker Compose, use host firewall rules.